**Q: I'm porting `custom_instructions` to Claude Code Action v1.0. I assume `--system-prompt` is the equivalent?**

No. The replacement for the deprecated `custom_instructions` input is `--append-system-prompt`, passed inside `claude_args`, the v1.0 input that carries CLI flags. That flag appends your text to the default prompt, which is how v0 behaved. `--system-prompt` does something different: it replaces the default prompt entirely, so it would not reproduce what `custom_instructions` did.

A v0.x line such as `custom_instructions: "Follow our coding standards"` migrates to:

```yaml
claude_args: |
  --append-system-prompt "Follow our coding standards"
```